Someone opening an Anthropic Cookbook is expected to arrive with basic technical skills and some API familiarity. The notebook spells out its prerequisites and points people to the Academy for further learning on a topic. This is why cookbooks are described as "not pure tutorials", the first item under "What Cookbooks Are NOT" in the cookbook-audit skill, the notebook review skill kept in the anthropics/claude-cookbooks repository.